The `content` of a mid-conversation `role: "system"` message is text-only. Such a message is an operator instruction appended to `messages[]` in the Claude API once a conversation is in progress, on models and platforms that support it (Claude Sonnet 5 does not). Whatever the application wants to convey through it, whether a mode switch, updated context or injected state, has to be written as text.